**GKE 1.35 and release 0.16.0**

GKE 1.35 is the Google Kubernetes Engine version required for rolling self-hosted Claude Managed Agents back to release 0.16.0 or any earlier release. The sandbox move to the Agent Sandbox `v1beta1` API takes a cluster that is below 1.36.3-gke.1767000 up to that version or a later 1.36 version, and GKE offers no return from there to 1.35. After that upgrade, those older releases are out of reach as rollback targets.